**What a vault is in Claude Managed Agents (Java SDK, beta)**

A vault is the object where Claude Managed Agents keeps credentials for MCP servers. It is separate from the agent, whose MCP server declaration has a name and a URL but no auth. A session brings the two together: its `SessionCreateParams` builder receives the ID of the vault with credentials for the declared server's URL through `.addVaultId(...)`.

```java
var session = client.beta().sessions().create(SessionCreateParams.builder()
    .agent(agent.id())
    .environmentId(environment.id())
    .asyncTools(BetaManagedAgentsSessionAsyncToolsEnabledParams.builder().build())
    .addVaultId(vault.id())
    .build());
```